Zero data retention (ZDR) does not cover Claude Managed Agents, the beta feature that runs agents on managed infrastructure. A single exception exists: self-hosted Managed Agents under Legacy ZDR. Sessions in Managed Agents are stateful resources, so the transcript of a session remains after the agent finishes its work and persists up to the point when you delete it.